The value of `--token-version` acts as a change detector for `setup init`, part of the MCP tunnels setup component on Claude Platform (research preview). It is a string with no default. When `setup init` is run again with a new value, the tunnel token is rotated. Both the Helm chart and the Compose example begin with `1`, so a later run like this one triggers rotation:

```bash
docker compose run --rm setup init --api-url="$API_URL" --output=dir:/path --token-version=2
```